`cache_control` breakpoints mark positions in a Claude API request for prompt caching, and four is the limit. In a computer use loop, one belongs after the system prompt and tool definitions. Up to three more go on the most recent turns, each on that turn's last `tool_result` block, and they advance every turn. Placing several inside one batch action (multiple computer tool calls in a single turn) makes them act as a single breakpoint, although each one still counts toward the four.